**What's the difference between the two off switches for Inference hooks? The one under Data and privacy looks more drastic.**

It is the stronger one. Turning **Allow for your organization** off in **Data and privacy** settings stops all Inference hooks checks for your Claude Enterprise organization and makes the Inference hooks settings unavailable until you turn it back on. Turning off only **Enforce verdicts** also stops checks but leaves the settings page available. Either way, your endpoint configuration, custom headers, and signing secret are kept.

Re-allowing the feature doesn't restart inspection. It forces **Enforce verdicts** off and clears a tripped circuit breaker, so your AI security server isn't contacted until you turn enforcement on again.